**Post-mortem: the refund questions that never improved**

*Context.* In this illustrative case, a team used `/claude-api hillclimb` to raise the eval score of a Claude-powered support bot, looping through run, read failures, change and rerun. Before the first round, the eval was checked and found trustworthy.

*What happened.* One failure bucket, questions about refund windows, stayed put for three rounds. Each round added refund content that looked correct on inspection. The team did not suspect the grader, because the eval had passed its opening check and no score had jumped implausibly.

*Root cause.* The canonical answer for those cases was stale. A trust check at the start cannot rule this out, nor can it rule out a rubric that is subtly wrong for just one feature. This is mid-run grader drift, and it looks like immobility: a feature that stays flat whatever content is added.

*How it was found.* After the stall, a fresh analyzer bucketed the remaining train-split failures by root cause. Grader drift is one of two patterns that such categorization reveals and the per-round analyzer cannot; the other is the long tail of small buckets.

*Rule to apply next time.* Once a bucket has resisted three rounds of correct-looking content, re-read its rubric before writing round four.

*Follow-up after correcting the grader.*

1. Everything was re-graded, every variant in place from stored outputs.
2. The shift was quantified by comparing old and new grades before overwriting: how many cases moved, and whether the variant ranking changed.
3. The user took part in deciding whether the rounds already run still stood. The previous best remained best and held its lead over baseline, so the loop continued.